A team may want a cron-scheduled agent to stop firing for a while, yet keep the ability to run it by hand and to bring the schedule back later. In the Claude Managed Agents beta, pausing the deployment gives exactly that: scheduled triggers are held back, manual runs remain possible, and the change can be undone. The call is `POST /v1/deployments/{deployment_id}/pause`, named PauseDeployment.